`document_too_large` and `document_unavailable` are `422` errors for Claude Doc and Claude Sheet exports on the Compliance API's Download Code Artifact Content endpoint. `document_too_large` means the export is over 16 MiB; do not retry. `document_unavailable` means there is nothing to export, for example because a Doc has no text tab, or a Doc or Sheet is in the trash. Retrying will not help unless that condition changes.